**Jurisdiction-specific adjustments in `/legal-response`**

As part of customizing a templated reply, the `/legal-response` skill in Anthropic's Legal Productivity Plugin lists four jurisdiction-specific adjustments for Claude: verify that cited regulations are correct for the requester's jurisdiction, adjust timelines to match applicable law, include jurisdiction-specific rights information, and use jurisdiction-appropriate legal terminology. The skill does not provide legal advice, and its responses should be reviewed by qualified legal professionals before being sent, especially for regulated communications.